**I use Claude Code's screen reader mode with VoiceOver. When I typed `/plan` I heard nothing about the mode changing. I thought mode switches were always spoken. Did the command fail?**

The silence doesn't mean the command failed. This is a known limitation: Claude Code in screen reader mode makes no announcement when a command changes the permission mode, and entering plan mode with `/plan` is one such case.

The spoken confirmation you remember comes from the keyboard shortcut. Cycling permission modes with `Shift+Tab` makes Claude Code announce the mode you land on, for example `[plan mode on]` or `[accept edits on]`. That announcement is printed once and isn't repeated on later redraws. If you want an audible confirmation, change modes with `Shift+Tab` instead of the command.